Capacity planning at a weather-data startup hits a blank: what will actually run on its machines once analysts can query the private forecast-archive server from claude.ai? Production is on Kubernetes, while a second office has a single Linux host.

For an MCP tunnel in Claude Enterprise, which turns a private Model Context Protocol (MCP) server into a custom connector, the company runs the tunnel stack. It is a few containers from images that Anthropic publishes. One deployment of the stack, in a cluster or on a host, is called an install, and a typical install has three parts:

- `tunnel-client`, the tunnel client, which connects out to Anthropic;
- `mcp-proxy`, the proxy, which matches requests to routes;
- `setup`, the setup component, which creates the proxy's certificate and its certificate authority.

The tooling depends on the location: Helm for the Kubernetes cluster, Docker Compose for the Linux host.